A 30-day FDA review of the IDE (investigational device exemption) submission comes first, IRB approval comes second, and only then may the study start. That order applies to Significant Risk device studies. A Non-Significant Risk study has a shorter path, starting after the institutional review board approves it with an NSR determination. Both sequences appear in the device portion of Section 10.6, "Safety Oversight," in the guidance that Anthropic's clinical-trial-protocol skill (anthropics/healthcare repository) gives Claude.